# A note to the engineer taking over the memory feature

You are inheriting a team assistant built on the Claude API with Claude Fable 5.1, a model with preserved thinking. Earlier thinking stays valid while the content ahead of it is resent unchanged. The assistant reads a stored memory that every teammate can write to, and three rules shape how we handle it.

First, the memory's text reaches Claude only inside a `tool_result` block, the block that returns a tool's output. Our users wouldn't expect Claude to trust notes that anyone can edit, and such text can carry indirect prompt injection. The rule covers the very first version we load as well as later ones. Keep the text out of system messages and out of the text of user messages, and don't place it in `system` for new conversations. A shared `AGENTS.md` or `CLAUDE.md` gets the same treatment.

Second, you have two ways to deliver the memory when it loads or changes. The simpler one is to tell Claude to read it with a tool and to leave the contents out of that request for a read. The other is to write the call yourself once the next user message is in place. Append an `assistant` message with a `tool_use` block, then a `user` message whose `tool_result` block contains the memory.

Third, save whatever our code adds to a message together with that message. If we attach a line of context at send time and fail to store it, the next request puts something different before the same thinking. Changing an earlier message can invalidate the thinking after it, and the request then fails the prefix check and can get a 400 error.